The practice profile of the law-student plugin in Anthropic's claude-for-legal repository is a file named `CLAUDE.md`, stored at this path:

```
~/.claude/plugins/config/claude-for-legal/law-student/CLAUDE.md
```

The profile survives plugin updates. It is the only file that the plugin keeps in that config location; everything else, including flashcard decks, session feedback and exam forecasts, is written to the student's working directory.